**My hand-written worker on Google Cloud is polling for work, but the queue stats show zero workers connected. What did I miss?**

Check for the `Anthropic-Worker-ID` header. On Claude Models on Google Cloud (Anthropic managed), you write your own worker for Claude Managed Agents (beta) self-hosted sandboxes, and the `workers_polling` stat, which reports connected workers, counts only those that send this header. A worker that leaves it off isn't included in the number.

Give the worker an ID that no other worker uses, and have it put that same ID in `Anthropic-Worker-ID` every time it polls for work. Keep the value constant from one poll to the next. After that, confirm that `workers_polling` is at least 1.